How workflows compare with agents is the subject of a lesson near the end of Claude Academy's course "Claude with Google Cloud's Vertex AI". Leading up to it are lessons on parallelization workflows, chaining workflows, routing workflows, agents and their tools, and environment inspection. A learner finds this whole sequence in the module titled "Agents and workflows".